Get Google-Managed Project Data Controls is an endpoint in the Providers group of the Claude API's beta organization endpoints. A call to it returns the encryption keys and storage buckets of one Google Cloud project for Claude on Google Cloud's Agent Platform, and it reports the status of each region as well. The method is GET, and the project is identified by the `{project_number}` segment of the path:

```
GET /v1/organizations/providers/google/projects/{project_number}/data_controls
```